AI Force, HCLTech's platform for running IT services for clients, was to have Claude and Claude Code integrated into it, according to Anthropic's announcement of October 21, 2026. The integration came with policy guardrails and exception handling. Anthropic described a division of labor in which agents handle the routine work and HCLTech engineers oversee high-impact changes.